**Q: We're planning a run of maybe forty variants. Will I just be staring at nothing until it finishes, or does Claude tell me how it's going?**

The design-space-explore skill in Claude for Manufacturing tells Claude to report progress as the batch runs, rather than returning nothing until every variant is done. Applying and verifying a parameter set is not instant, and a batch of even a few dozen variants can run for minutes, so a run of your size falls in that territory. The reason for the updates is practical: from the outside, a stalled CAD connection and a slow but working one look identical unless progress is being reported along the way.